# Decision Guide: Single Computer Tool or Computer Toolset?

Among the computer use definitions in the beta Claude Messages API (`POST /v1/messages`) are the single tool `computer_20251124` and the toolset `computer_toolset_20260801`. The questions below separate them.

**Does the definition need display settings?** The single tool is declared with `type: "computer_20251124"` and `name: "computer"`, and it requires the numbers `display_height_px` and `display_width_px`. It also accepts `display_number`. A toolset entry has room for none of these, because its only fields are `type`, `configs` and `cache_control`. Neither `display_number` nor `enable_zoom` belongs on it.

**Should one entry stand for the whole family?** That is the purpose of the toolset (`BetaComputerToolset20260801`). One nameless item in `tools[]` declares the computer tool family, whose individual parts are called members.

**Do individual members need to be adjusted or switched off?** The toolset's `configs` object takes overrides under these keys: `type`, `cursor_position`, `double_click`, `hold_key`, `key`, `left_click`, `left_click_drag`, `left_mouse_down`, `left_mouse_up`, `middle_click`, `mouse_move`, `right_click`, `screenshot`, `scroll`, `triple_click`, `wait` and `zoom`. All members begin enabled, and zoom is no exception. Any member disabled through `configs` is taken out of the schema of the tool that the model is served.

**Where is zoom set?** The single tool uses the top-level `enable_zoom` field, and the toolset uses `configs.zoom.enabled`.

| | `computer_20251124` | `computer_toolset_20260801` |
|---|---|---|
| `name` | `"computer"` | not present |
| Width and height | required | not fields of the entry |
| Zoom setting | `enable_zoom` | `configs.zoom.enabled` |
| Per-member overrides | no `configs` field | `configs` |

Choose the toolset for per-member control, and the single tool when `display_number` must appear in the definition.